Work that you repeat several times a day in Claude Code is worth packaging once so that teammates can reuse it. Anthropic's Claude Code team sets the threshold at anything done more than once daily. An older location, `.claude/commands/`, is now legacy, although it continues to function. The recommended home for such a workflow is a skill, written to `.claude/skills/<name>/SKILL.md` and checked in so that the whole team has it.